**Questions and answers about the Third Bridge plugin for Claude**

*Where is the plugin found?*
It appears among the plugins in the Claude marketplace on claude.com, at https://claude.com/marketplace/plugins/third-bridge, under the name Third Bridge.

*How does the listing sum it up?*
The tagline reads "Expert-led enhanced insights".

*What kind of work is it meant for?*
Financial and business analysis. The plugin is offered as a way to incorporate what industry experts know, both their insights and the context that they supply, into that analysis.

*How many tools does it list?*
One. A single entry appears under the heading "Tools", and its name is `third_bridge_content_query`.

*What does a user query with the plugin?*
The Third Bridge Library, which holds expert content and data. The stated goal of querying it is to draw out high-quality, reliable information.

*Who says that the Library is best-in-class?*
Third Bridge does. The company describes its Library as both best-in-class and substantial, and those terms should be read as its own characterization.

*Is the tool named after the tagline?*
No. The tagline and the tool name are separate. "Expert-led enhanced insights" is the short description shown under the plugin's name, while `third_bridge_content_query` is the identifier of the only tool that the Third Bridge plugin lists.